**Pushed a rebuilt `tunnel-gateway` for our TLS-intercepting proxy, but I see no `GATEWAY_IMAGE` setting for Compose. What's the variable?**

It's `PROXY_IMAGE`. On a Docker Compose install of the Claude Enterprise MCP tunnel, you pin images in `.env`: `PROXY_IMAGE` is for `tunnel-gateway` and `TUNNEL_CLIENT_IMAGE` is for `tunnel-client`. Each value has the form `<repository>@<digest>`, using your own image's repository and digest:

```bash
PROXY_IMAGE=registry.example.corp/tunnel-gateway@<digest>
TUNNEL_CLIENT_IMAGE=registry.example.corp/tunnel-client@<digest>
```

Change the variable for each image that you built with the forward proxy's certificate authority (CA), which in your case is just the first. Sign in to your registry on every host. If the install's files don't exist yet, record the repository and digest for later.